Setting the effort level for part of a conversation is possible, as a beta, on Claude Models on Google Cloud (Anthropic managed). The supported Opus models are Claude Opus 5.6, Claude Opus 5.5 and Claude Opus 5. Claude Sonnet 5.6, Claude Sonnet 5.5 and Claude Haiku 5.5 are covered as well, along with Claude Fable 5.2, Claude Fable 5.1, Claude Mythos 5.2 and Claude Mythos 5.1. The value goes in the `output_config` of a system message, and the feature is called per-message `effort`.